`intervention_metadata.json` holds intervention information, including device or drug and the indication. `01_clinical_research_summary.json` holds the output of a ClinicalTrials.gov search and a search for FDA guidance. The first file comes from step 0 (Initialize) and the second from step 1 (Research) of the Clinical Trial Protocol skill, a Claude Code skill in the anthropics/healthcare repository.